**Are Claude skills only for individual teams? Design wants everyone's charts to follow our brand.**

They can work across departments too. A skill is a set of instructions telling Claude how to do a task, and admins can provision one for every Claude user in the organization. If your design team releases an org-wide branding skill and admins provision it, charts that the Finance team creates with Claude follow those branding guidelines. Other workflows cut across departments in the same way. Performance review skills can help managers draft self-reviews or compile peer feedback. A company wiki can be built by connecting Claude to your knowledge base and pairing it with skills that know how to search and synthesize it.